Whenever Claude Fable 5.2 declines a question, a chemistry homework helper catches the refusal and sends a second request to another model through hand-written retry code. The Claude API can do this on the server. Refusal fallbacks, a beta feature, let a request name a fallback model in the `fallbacks` parameter. After a policy decline, the API re-runs the same request on that model inside the same call. Nothing happens automatically: fallbacks are opt-in, and a declined request without the parameter simply stops with `stop_reason: "refusal"`. For `claude-fable-5-2`, including it by default is recommended. The developer adds the header `anthropic-beta: server-side-fallback-2026-07-01` and this body field:

```json
"fallbacks": [{"model": "claude-opus-4-8"}]
```

The app should still check `stop_reason`, because the fallback model can refuse as well.